The same Agent SDK tool gets a different full name depending on where it is registered in the Python library of Anthropic's agent-sdk-workshop. Listed under the `"knowledge"` key of the `TOOL_CATALOG` dict, `send_slack_message` is written as the first string below, and under a `"notifications"` key it is written as the second.

```python
"mcp__knowledge__send_slack_message"
"mcp__notifications__send_slack_message"
```

The middle segment repeats the dict key, with two underscores on either side, following the convention `mcp__<category>__<tool_name>`.